Before recommending any add-on to his consulting clients, Marcus writes down exactly what comes inside it. One client runs on Temporal and has asked him what Claude would gain from the marketplace offering for that platform.

The Temporal plugin for Claude, listed at claude.com/marketplace/plugins/temporal, includes four skills. Under "What's included", the listing names them:

- `temporal-cloud-setup`, which sets up Temporal Cloud and runs a sample Workflow on it.
- `temporal-developer`, for developing, debugging and managing Temporal applications.
- `temporal-ops`, for administering and diagnosing running Temporal Cloud or self-hosted Temporal Server environments.
- `temporal-serverless`, for deploying and operating Temporal Workers on serverless compute (AWS Lambda).

Marcus puts all four names in his note and matches each to the client staff who do that work. He also records that the listing page carries an "Add to Claude" link.